A release manager pins every dependency in her team's projects. The team is moving to the newer copy of Anthropic's examples for running agents on its own compute, and she wants to know whether the client library versions she pinned are still new enough.

If she pinned them at the old minimum, they are not. The examples are the self-hosted sandboxes for Claude Managed Agents, Anthropic's hosted runtime for stateful, tool-using agents. When they moved from anthropics/claude-cookbooks to anthropics/claude-quickstarts, the minimum SDK version rose from 0.97 to 0.124. The new floor applies to both packages, `@anthropic-ai/sdk` and `anthropic`.

Version 0.124 is where per-session secrets arrived. On Daytona, Modal and Vercel, each sandbox now gets such a secret instead of holding the environment key, and a work item without one is refused. She should raise both pins to at least 0.124.